**`bypassPermissions` mode and Claude Code watches**

`bypassPermissions` is a permission mode of a Claude Code session, and it blocks a watch from starting. A watch is Claude's ongoing work on a pull request, which follows `/ship`'s review or begins when you type `/steward`. The fix is to switch the session to a different permission mode, provided that the new one isn't plan mode. You can then type `/steward`, or `/ship` if the message says to run it again.